**Besides changing effort, can the prompt itself get Claude Opus 4.8 to use the tools I give it more often?**

It can. Claude Opus 4.8 leans toward reasoning over tool calls, so when you want more tool use, instruct it explicitly about when to use its tools and how to use them properly. Web search is a typical case: if the model is not using your web search tools, clearly describe why it should use them and how. A prompt for a news-summary agent, for example, could explain that answers depend on recent events and that the model should search before summarizing. Raising effort to `high` or `xhigh` is the other lever.